**We have one shared helper that builds the `thinking` setting for every model. Can I hardcode it to adaptive and delete the budget code path?**

Only if none of your traffic goes to Claude Haiku 4.5 or Claude Opus 4.5. Those two models have a single thinking mode, extended thinking, in which `thinking.type` is `"enabled"` and `budget_tokens` sets a fixed budget. Adaptive thinking isn't available on them, so their Claude API requests need to keep `budget_tokens`.

Have the helper branch by model for now. The budget path can go once those workloads move to a model that has adaptive thinking, such as Claude Sonnet 4.6. Claude Opus 4.5 is a deprecated model, so plan that move around its retirement date; the Model deprecations page lists the date and the replacement.